Whether a brand review has a standard to measure against depends on local settings. A style guide configured there is picked up without any question to the user. When no guide is configured, the user is invited to paste guidelines, share a file or describe the brand voice, and the fallback is a general review for clarity, consistency and professionalism. These are the instructions that the `brand-review` skill gives Claude in Anthropic's Marketing plugin, part of the anthropics/knowledge-work-plugins repository.